The Bloomberg Law plugin for Claude lists 17 tools, and every name begins with `BLAW__docket_`:

```
BLAW__docket_download_entry
BLAW__docket_execute_alert_creation
BLAW__docket_execute_filing_request
BLAW__docket_execute_track_creation
BLAW__docket_execute_update_dockets
BLAW__docket_get_docket_cost
BLAW__docket_get_entries
BLAW__docket_get_filing
BLAW__docket_get_metadata
BLAW__docket_get_outcome_prediction
BLAW__docket_get_pleading_cost
BLAW__docket_preview_alert_creation
BLAW__docket_preview_filing_request
BLAW__docket_preview_track_creation
BLAW__docket_preview_update_dockets
BLAW__docket_search
BLAW__docket_visualize_search_results
```

These tools belong to a Claude marketplace plugin that connects Claude to Bloomberg Law MCP, giving access to federal and state court dockets for research and case monitoring.